A sticky note on Mei's monitor lists which fields she thinks each health record must contain. She maintains the export code for a physiotherapy practice's software, and the receiving system keeps rejecting some of her records as incomplete. Her note is clearly missing something.

What Mei is tracking by hand are cardinality rules, the rules in HL7 FHIR R4 that separate required fields from optional ones. HL7 FHIR R4 is a standard for healthcare data exchange. The FHIR Developer agent skill for Claude Code includes knowledge of these cardinality rules along with FHIR resource structures, so it suits the question of how a record should be shaped and what it has to contain. She installs the skill in Claude Code, then asks Claude Code to review her export code against the required fields:

```
/plugin marketplace add anthropics/healthcare
/plugin install fhir-developer@healthcare
```